An operations lead at a regional land trust keeps an inventory of every integration the staff use, with one column for the exact functions each integration adds. The fundraising team has just connected its donor platform to Claude, and she needs to fill in that column accurately.

The integration is the Givebutter app for Claude, and its marketplace listing names five tools:

```
givebutter_help_center
givebutter_load_entity_context
givebutter_query
givebutter_who_am_i
givebutter_widget_helper
```

All five names begin with the prefix `givebutter_`, which makes them easy to recognize in her inventory. She can copy the list as written and record alongside it that the app is built and maintained by Givebutter and connects a Givebutter account to Claude.